**Questions and answers: who owns the conversation in the Claude SDK tool runner?**

*What does the runner do on each pass through my loop?*
The tool runner, a beta SDK helper that automates the agentic loop on the Messages API, repeats four steps. It sends a request built from its current state. It yields Claude's response message to your loop body. Your code reads that message and may change the runner's state before the next API call. When your body returns, the runner checks whether its message history was modified.

*What happens if I leave the history alone?*
The runner stays in charge. A message with tool calls causes it to append the assistant message and the tool results, then send another request. A message with no tool calls ends the loop.

*And if I change it?*
The automatic append is skipped, and the runner proceeds with your state exactly as you left it. This is called taking over message history, and the method for doing it depends on the SDK.

*Why would I take over?*
There are three typical reasons: to retry a turn by discarding the response and resending, to inject a follow-up message, or to build the tool result yourself.

*What becomes my job when I do?*
Keeping the conversation valid. The assistant message and tool results from that turn are not added for you, so append the assistant message and a tool result yourself if the turn should count. Make your changes conditional, so that the loop is still able to exit once Claude stops calling tools.

*Can I cap the loop?*
Yes. Pass `max_iterations` in Python and TypeScript, `maxIterations` in C# and PHP, `.maxIterations()` in Java, or `MaxIterations` in Go.